A reader looking at a reported figure may want to follow it back to a specific filing and a specific reporting period. Whether that is possible is a question that the Financial Services Interest Group (FSIG), a Model Context Protocol (MCP) community group, raises for discussion. It serves as the illustration for the topic called data lineage and citation, which is not a predefined deliverable.